`CMA_MAIL__HOST` is the environment variable form of `mail.host`, a required email setting of a self-hosted Claude Managed Agents server. The value is the hostname or IP address of the SMTP server, written with no port. The SMTP server's certificate must match it, and on Docker Compose the full hostname is needed. Docker Compose and Kubernetes deployments put this setting in the settings file:

```yaml
mail:
  host: smtp.example.com
  from: cma-server@example.com
  recipients:
    - alerts@example.com
```

The port has its own setting, `mail.port`.